The VideoDB connector for Claude lists several tools for questions, clips, subtitles, thumbnails and downloads. The question tools are `ask_video` and `ask_collection`. The clip tools are `generate_clip`, `compile_clips` and `create_highlight_clip`. Subtitles and thumbnails are covered by `add_subtitles` and `generate_thumbnail`, and the download tools are `download_stream` and `download_timeline_render`.